**Worked example: preparing an interactive workshop with Menti in Claude**

A facilitator is planning a workshop and wants participants to contribute during the session. She uses Menti, Mentimeter's plugin for Claude, and follows the sequence that Mentimeter describes.

1. **Describe the questions.** She explains what she wants to ask her audience: which topics the group wants to cover, and what ideas people bring with them. Mentimeter says that Menti creates the right interactive slides from a description like this, and that a meeting idea can become a Menti in seconds. Workshops are among the settings the company names, along with town halls, lectures and classes.

2. **Review the interaction types.** Mentimeter lists four ways of engaging an audience: real-time polls, live quizzes, Q&As and word clouds.

3. **Revise the slides.** She rewords one question and moves another to the start. The slides that Menti creates can be edited and reordered as much as the user likes.

4. **Set response visibility.** Responses can be visible to everyone or kept private. Mentimeter's stated reason for the private option is to reduce bias, and she selects it for that purpose.

5. **Run the session.** Participants join from a phone or a laptop. According to Mentimeter, they can answer questions, share ideas and contribute in the moment, whether the audience is online or gathered in person.